**`session.status_idle` is the wrong cue for answering run threads**

`session.status_idle` reports that a Claude Managed Agents (beta) session has gone idle, but it may not arrive while a workflow run's thread waits on your client. The session can remain `running` as long as other threads work in the run, which is an execution of an agent-written program that runs many agents. Respond to each tool call as its event arrives. After the server archives the thread, a tool result has no effect and can return 400.